**My self-hosted sandbox worker has `environments.update` but gets a 403 when it asks for work on Claude Models on Google Cloud (Anthropic managed). What am I missing?**

You're missing `environments.processWork`, a separate Google Cloud IAM permission. `environments.update` authorizes only `POST /v1/environments/{environment_id}`, a change to the environment itself. Worker actions on the environment's work items fall under `environments.processWork`:

```
GET  /v1/environments/{environment_id}/work/poll
POST /v1/environments/{environment_id}/work/{work_id}
POST /v1/environments/{environment_id}/work/{work_id}/ack
POST /v1/environments/{environment_id}/work/{work_id}/heartbeat
POST /v1/environments/{environment_id}/work/{work_id}/stop
```

Those routes poll for work, update a work item, acknowledge it, send a heartbeat for it, and stop it. The permission ships in `roles/claude.user` and `roles/claude.admin`, and either role also has the other permissions that a worker needs to run a session.